`mcp_server_managed_auth_issuer_registered` is an activity in the Claude Compliance API feed (GET `/v1/compliance/activities`). It records that an administrator asked an MCP server's authorization server to trust an identity issuer for the organization's enterprise managed authorization, also called auto-connect. The event is recorded whether the server accepted the request, refused it or gave no clear answer. Coverage has gaps: most attempts that ended before Claude tried to send the request are not recorded, for example when the administrator declined at the authorization server's sign-in page. Rarely, an attempt that got further may also go unrecorded.